`description` and `metadata` annotate an agent in Claude Managed Agents, and `agents.create()` requires neither. `description` is a string of up to 2048 characters. `metadata` is an object of arbitrary key-value pairs, limited to 16 pairs, with keys of at most 64 characters and values of at most 512. A TypeScript SDK example:

```ts
const agent = await client.beta.agents.create({
  name: "Coding Assistant",
  model: "claude-opus-5-6",
  description: "Reviews pull requests for the web app.",
  metadata: { team: "frontend" },
});
```